# Worked example: sorting two failures during a Claude apps gateway pilot

An administrator piloting Claude apps gateway hears from two developers. One cannot finish signing in from Claude Code, and the other is signed in but gets failing model requests.

**Narrowing the field.** The gateway enforces per-IP rate limits on its device-grant endpoints, set through `rate_limits`. Those limits touch only the sign-in flow, so they are worth checking for the first developer and can be ruled out for the second.

**The login case.** The first developer runs this command and reproduces the problem:

```bash
claude --debug-file ./claude-debug.txt
```

The administrator pairs the resulting file with the gateway's audit log covering the same window.

**The inference case.** For the second developer, the administrator notes the model requested and the configured upstreams, then pulls the audit log for that request.

**A finding along the way.** The pilot turns out to be running on plain HTTP, which the gateway does not refuse. Before production, the administrator will serve `public_url` over HTTPS, choosing between `listen.tls` on the gateway's listener and a TLS-terminating ingress in front of plain-HTTP replicas. Either choice requires `listen.public_url`. The identity provider must serve HTTPS in production too, and the ingress gets `Strict-Transport-Security`.

**Sending the reports.** The available routes are Claude Code support, the Anthropic account team, and an issue at `github.com/anthropics/claude-code/issues`. Ahead of any public post, the administrator reviews and redacts both files, because the audit log records developer identities and the debug file records hook and MCP server output from the developer's machine.